Access tokens with the `org:admin` scope are short-lived. That matters when you use one with the Claude Platform Admin API to set up customer-owned storage on Google Cloud Storage, the Enterprise Frontier Safeguards (beta) feature that keeps a workspace's Sealed Safety Data in your own bucket. If a request returns a 401 error, get a new token. The rule is the same for cURL, the `ant` CLI and the Anthropic SDKs, and in each case the new token goes in the `ANTHROPIC_AUTH_TOKEN` environment variable.